**With 60 RPM on the Claude API, is it smarter to send everything in the first second or spread it across the minute?**

Spread it out. A limit can be enforced over a shorter interval than its name suggests: 60 requests per minute (RPM) might be applied as 1 request per second. A short burst can therefore exceed the limit and trigger rate limit errors even when the minute's total stays at or below 60.

The Claude API rate-limits with the token bucket algorithm. Your capacity is replenished continuously, up to your maximum limit, and isn't reset at fixed intervals. There's no minute boundary at which a full allowance reappears, so evenly paced requests suit the mechanism better than front-loaded batches.